**Worked example: one file in, one file out with the Files API and Claude Managed Agents**

A developer has a spreadsheet of sales figures and wants a Managed Agents session to produce a summary report from it. The Files API serves both ends of this job, since it manages files used as session resources and also delivers files that the agent writes to `/mnt/session/outputs/`. The calls use the TypeScript SDK's `client.beta.files` methods.

**Step 1: upload the input.** The spreadsheet, held in the variable `file`, is sent to the Files API so that it can serve as a session resource. The underlying request is `POST /v1/files`.

```ts
await client.beta.files.upload({ file });
```

**Step 2: let the agent work.** The developer asks the agent to save its report in `/mnt/session/outputs/`, the directory whose files can be downloaded through the Files API.

**Step 3: download the report.** With the report's file ID in `reportId`, the developer fetches the content. This maps to `GET /v1/files/{id}/content`, and the SDK hands back a `Response`.

```ts
const response = await client.beta.files.download(reportId);
```

**Step 4: delete the input.** The spreadsheet will not be used again, so the developer removes it by its ID, stored in `inputId`. The request is `DELETE /v1/files/{id}`.

```ts
await client.beta.files.delete(inputId);
```

Upload is the only one of these three calls that takes the file itself. Download and delete each take a file ID.